**Three costs to weigh before removing an attestation**

Removing an attestation from a control on the claude.ai Security posture page can cost three things. Any comment saved with it is gone permanently, even one hidden from the member taking the action. An attestation that was still in effect comes to an end. The option to attest on the same control may also be missing afterward. These are the consequences of clearing, which the page offers as **Clear attestation**.